**The model picker in Claude Desktop with Claude for Government**

The model picker in Claude Desktop reflects new and retired models when the app is connected to Claude for Government, and the device's configuration profile needs no change for that to happen. The configuration profile is what a device management system pushes to managed devices to tell the app where to reach Claude for Government. One exception matters for planning: a model can need a newer version of Claude Desktop.